**Writing the elapsed time into the newest message (Python)**

To let a Claude model see how many seconds a task has used, a Python agent loop records a start time and, before each Claude API request, stamps the latest entry in its conversation list. The newest user message can end in two ways. One ending in a `tool_result` block gets the stamp added to that result's content, and any other gets a fresh text block. A small function named `add_clock` handles both cases, with `history` holding the messages and `TIME_LIMIT` holding the limit in seconds.

```python
def add_clock(message, seconds):
    clock, last = f"elapsed {seconds:.0f}s / {TIME_LIMIT}s", message["content"][-1]
    if last["type"] == "tool_result":
        last["content"] += f"\n\n{clock}"
    else:
        message["content"].append({"type": "text", "text": clock})

task_start = time.perf_counter()
while True:
    add_clock(history[-1], time.perf_counter() - task_start)  # the newest message only
    ...
```